**Q: I ran the admin login in a dedicated terminal tab, so my other tabs are unaffected, aren't they?**

Not entirely. Consider the `ant` CLI sign-in that requests the `org:admin` scope for a Claude Console organization:

```bash
ant auth login --profile admin --admin
```

Besides signing you in, this command makes `admin` the CLI's active profile, and the active profile is shared with your other shells. Until you switch back, any client in those tabs that relies on the active profile, including the `ant` CLI itself, can run as an admin. An admin sign-in can make changes across the organization. To end this, reactivate the profile you had before. If it was `default`, run `ant profile activate default`.